Escaping quotes inside quotes is what slows down a technical writer who wants to try a quick prompt from her terminal. Each attempt at strict JSON on the command line ends in a misplaced quotation mark.

The `ant` CLI, the official terminal tool for the Claude Platform, eases this. Its structured flags, such as `--message`, take relaxed JSON or YAML, which means that keys can go unquoted. Once she has logged in with `ant auth login` or set `ANTHROPIC_API_KEY`, she sends a message with `ant messages create`:

```sh
ant messages create \
  --max-tokens 1024 \
  --message '{role: user, content: "Hello, Claude"}' \
  --model claude-opus-5-6
```

In this example `role` and `content` carry no quotes, `--max-tokens` is set to 1024, and `--model` names `claude-opus-5-6`.